One task, carried to completion in Claude Code, does not have a single fixed cost. According to Anthropic, the amount paid for identical finished work can differ a great deal depending on how the tool is used. That observation is the starting point of "Maximizing Value from Claude Code", an on-demand Anthropic webinar featuring Lydia Hallie that traces where a session's tokens go.